**`BetaDirectoryConnector`**

`BetaDirectoryConnector` is an object in the Claude Platform's beta Connectors API that holds a connector's listing in the connector directory. It appears embedded, and it serves to identify one of three things: a Connector Request, a Connector Request Block, or the listing a Connector was added from. The API reference describes it as "Not a resource of this API."